SEP-1024 (created 2025-07-22) counts social engineering and arbitrary code execution among the attack vectors of one-click local Model Context Protocol (MCP) server installation. The social engineering risk is that users grow comfortable executing commands labeled as "MCP servers" without proper scrutiny, which leaves them susceptible to malicious configurations. The arbitrary code execution risk is that attackers embed harmful commands in MCP server configurations and distribute them through legitimate channels: repositories, documentation and social media.